Setup for the Claude Cookbook guide "Classification with Claude" (May 19, 2024) begins with one installation command that brings in six Python packages: `anthropic`, `voyageai`, `pandas`, `numpy`, `matplotlib` and `scikit-learn`. The guide's package list writes the last one as sklearn, while the command itself uses the name `scikit-learn`. After this step, the guide loads API keys from the environment and sets the model name for its insurance support ticket classifier.

```
%pip install -U anthropic voyageai pandas numpy matplotlib scikit-learn
```